**`claude plugin install` and manifest failures**

`claude plugin install` is the Claude Code shell command for installing a plugin without starting a session. When the plugin's `.claude-plugin/plugin.json` is corrupt or invalid, the command reports `Failed to install plugin "<name>@<marketplace>":` and exits with code 1. Read the plugin's name from that prefix. The `<name>` shown in the `has a corrupt manifest file` or `has an invalid manifest file` line can be a temporary directory name in the shell.